**Worked example: when the pricier model has the cheaper cache read**

A support bot keeps a 40,000-token product manual in the prompt cache and reads it 10,000 times, for 400 million cache-read tokens. For simplicity, assume every read hits the cache. The manual easily clears the minimum cacheable prompt length on Claude Opus 5, which is 512 tokens.

**Step 1: Claude Opus 5.** Per million tokens, the model charges $5 input, $25 output, $6.25 for a 5-minute cache write, $10 for a 1-hour cache write and $0.50 for a cache read. Writing the manual once costs $0.25 (5-minute) or $0.40 (1-hour). The reads cost 400 × $0.50 = $200, against $2,000 as ordinary input. Separately, the Batch API takes 50% off input and output.

**Step 2: other models.** A cache read is a percentage of base input price, and the percentage depends on the model.

| Model | Base input / output | Read rate | 400M reads |
| :-- | :-- | :-- | :-- |
| Claude Opus 5 | $5 / $25 | 10% | $200 |
| Claude Fable 5.2 | $8 / $40 | 2.5% | $80 |
| Claude Opus 5.6 | $4 / $20 | 5% | $80 |
| Claude Sonnet 5.6 | $2 / $10 | 5% | $40 |

**Step 3: read the result.** Claude Fable 5.2 is the only current model with base prices above Claude Opus 5 (Claude Haiku 5.5, from $0.10 / $0.50, is also below it), yet its reads here cost $120 less. Its uncached input and output still cost more. The 2.5% rate also covers Claude Mythos 5.2, Claude Fable 5.1 and Claude Mythos 5.1; the 5% rate also covers Claude Opus 5.5 and Claude Sonnet 5.5.